**I'm new to the Zoom Video SDK for Web. I assumed the command channel connects by itself once I join, so I just added a `command-channel-status` listener and waited. Isn't joining enough?**

No, joining alone does not activate it. The `command-channel-status` event reports changes in the connection of the command channel, which exchanges custom messages within a session. According to the Zoom plugin's Web command channel guide in Anthropic's knowledge-work-plugins repository, when that event never fires, the cause is that `getCommandClient()` was not called. You must call `client.getCommandClient()` explicitly, after join, to activate the channel:

```javascript
await client.join(topic, jwt, userName);
const cmdClient = client.getCommandClient();
client.on('command-channel-status', (status) => { /* ... */ });
```

The `status` value is a boolean: true when connected and false when disconnected.